**Two conditions for fast mode on an agent**

Getting fast mode in Claude Managed Agents takes a suitable model and the right shape of configuration. The model must have fast mode, and the agent's `model` field must be an object, because a bare model ID string cannot carry extra settings. With `claude-opus-5-5`, the field's value is:

```json
{"id": "claude-opus-5-5", "speed": "fast"}
```

The switch itself is the `speed` key set to `"fast"`.